**Which release of a constrained dependency a user receives**

A user can end up on an earlier release of a plugin dependency in Claude Code while still staying inside the declared range. This can happen when the newest matching release doesn't support the Claude Code version that the user runs. The starting point is the highest git tag within the range, taken from the repository that hosts the dependency. For a dependency named `secrets-vault`, the candidates are tags that begin with `secrets-vault--v`, and the range comes from the `version` field of the dependency entry in `.claude-plugin/plugin.json`:

```json
{ "name": "secrets-vault", "version": "~2.1.0" }
```